**Buy usage credits** is a step in Claude Tag setup that appears where the spend limit picker is normally shown on **Launch Claude Tag**. It appears when the organization pays by card in US dollars and has no credits loaded. You can load credits, or select **Skip** to continue without them, but nothing runs in Slack channels until the balance is funded. Invoiced organizations and organizations billing in other currencies get the spend limit picker regardless of their balance.